**When a saved `slch_` identifier returns 404**

A saved identifier beginning with `slch_` can start returning 404 in Claude Tag's beta Claude API. This happens when the Slack channel was removed and set up again, or when a channel that is not configured received a new identifier. The old value goes on returning 404; looking the channel up by its Slack identifiers yields the new one. Apart from these cases the identifier is stable while the channel is set up, and `created_at` is unchanged whenever it is. The field holding it is the channel's `id`.